**I'm new to front-end work and I keep worrying about imports coming from the wrong library. Does Tseha give Claude anything that says which packages a project should use?**

It does, through what Tseha calls package definitions. These say which component packages are assigned to a project. Tseha's listing in the Claude marketplace gives the reason for them: so that imports always come from approved sources. That "always" is the listing's own claim about the feature's purpose. Package definitions are one part of the organization-specific information that Tseha delivers to Claude, and they sit alongside the design system's component list, which includes import paths for the UI components.